Claude for Government's Analytics API, which is in beta, provides endpoints for usage and for cost. These are the same usage and cost endpoints that Claude Enterprise offers. The Claude changelog described the API this way on Dec 17, 2026, when it announced usage and estimated spend views for Claude for Government.